`server_tool_use` blocks in a Claude API response show what a server tool ran and what came back. Server tools, such as `web_search` and `code_execution`, are run by Anthropic. When a turn calls only server tools, the server-side loop runs the operation and feeds the output to the model before the response reaches the application, unless that loop stops before completing. In the common case, the application enables the tool and reads the final answer.